**Q: Our services call the Claude API from C#, Go, Java and Rust. In these typed SDKs, how do we actually send `speed` as null on a fallback entry instead of leaving it out?**

Each of the four SDKs has a dedicated form for a `null` speed on a fallback entry, which is the item naming a model to try after a refusal.

C#:
```csharp
new BetaFallbackParam(model) { Speed = null }
```

Go:
```go
ExtraFields: map[string]any{"speed": nil}
```

Java:
```java
.speed(Optional.empty())
```

Rust:
```rust
Nullable::Null
```

Go passes the value through `ExtraFields`, and Java uses an empty `Optional`. With server-side fallback, mind the beta: `null` means standard speed under `server-side-fallback-2026-07-01`, while `server-side-fallback-2026-06-01` treats it as not set.